Before a client workshop, Sofia, an agency art director, wants a cheat sheet for tidying mockups quickly: bundling pieces, mirroring an arrow, checking alignment. Half her team uses Windows.

Claude Design has keyboard shortcuts for these jobs. Layers are the text, shapes, and images in a design.

| Action | Mac | Windows |
|---|---|---|
| Copy, paste | Cmd+C, Cmd+V | Ctrl+C, Ctrl+V |
| Cut a layer | Cmd+X | Ctrl+X |
| Group layers | Cmd+G | Ctrl+G |
| Ungroup layers | Cmd+Shift+G | Ctrl+Shift+G |
| Flip horizontally, vertically | Shift+H, Shift+V | Shift+H, Shift+V |
| Select all | Cmd+A | Ctrl+A |
| Zoom in, zoom out | Cmd+Plus, Cmd+Minus | Ctrl+Plus, Ctrl+Minus |
| Fit to the window | Cmd+0 | Ctrl+0 |
| Show or hide layout guides | Shift+G | Shift+G |

Sofia flags one lookalike on her sheet. Shift+G alone toggles the layout guides, while Cmd+Shift+G (Ctrl+Shift+G on Windows) ungroups layers.